An architect uses a Claude plugin whose helper program is started by the app itself. It works at his desk, but from his phone's Claude chat the helper's tools are absent.

That helper is a local MCP server: a command the app starts, a category that includes `.mcpb` bundles. Chat ignores local MCP servers, whether the conversation is on claude.ai, in the desktop app, or in the mobile apps. Claude Code loads them. Cowork, meaning tasks in the Claude desktop app, loads them only when the Cowork session runs on your computer.

He can spot such a server in advance. On the web, the plugin's page marks it **Runs in each session** or lists it apart from the plugin's other connectors. For work that needs it, he should use Claude Code or a Cowork session running on his own computer.